**Questions and answers about the TikTok for Business MCP Server**

*What does it connect?*
According to its Claude marketplace listing, the TikTok for Business MCP Server lets its users connect Claude directly to the TikTok Ads platform. The listing calls it a standardized bridge.

*What is it built on, and who is it for?*
It is built on the Model Context Protocol, abbreviated MCP, and the listing names developers and advertisers as the people it serves.

*How many tools come with it?*
The listing names 24 tools, meaning named operations that the server exposes to AI agents.

*Which tools mention advertisers or identities?*
Two names refer to advertisers, `advertiser_info_get` and `auth_advertiser_get`. Two more begin with `identity`, namely `identity_get` and `identity_video_get`. The list also includes `bc_get` and `page_get`.

*Does the plugin have tools for catalogs?*
Yes. Six of the 24 names, a quarter of the list, begin with `catalog`. The shortest is `catalog_get`. The other five add a more specific subject to the name:

- `catalog_feed_get`
- `catalog_overview_get`
- `catalog_product_get`
- `catalog_set_get`
- `catalog_video_package_get`

*Is there a listed catalog tool whose name ends in something other than `_get`?*
No. All six catalog tools in the TikTok for Business listing end in `_get`, as do the advertiser and identity tools named above.